A software agency keeps one Claude workspace per client and runs an inventory job that matches every API key to its client. On Claude API version `2026-10-21`, the job can no longer tell where any key belongs.

The Admin API removed `workspace_id` from API key responses for list, retrieve and update. Its replacement is `scope`, which describes what the key is scoped to. For a workspace key, `scope.workspace_id` holds that workspace's real ID, and this is true of the default workspace too. A key scoped to the organization has no `workspace_id` at all, and its `scope` is:

```json
{"type": "organization"}
```

The job should handle that organization case separately and read `scope.workspace_id` for the other keys. Requests that narrow the results need no edit, because the `workspace_id` filter on the API key list endpoint is unchanged.